`InputRequest` and `InputResponse` are union types in the TypeScript schema of Model Context Protocol (MCP) proposal SEP-2322, created 2026-02-03. They cover server-initiated requests and the client's results, and the plural interfaces are string-keyed maps of them. The proposal is Final and historical, so the current specification governs.

```typescript
export type InputRequest =
  CreateMessageRequest | ElicitRequest | ListRootsRequest;

export interface InputRequests {
  [key: string]: InputRequest;
}

export type InputResponse =
  CreateMessageResult | ElicitResult | ListRootsResult;

export interface InputResponses {
  [key: string]: InputResponse;
}
```